Storage, reads, writes, key operations and any applicable network transfer appear on the cloud provider's bill, while Anthropic's own charge is zero. On the legal side, the customer's agreement with Anthropic governs use, for instance the Service Specific Terms, the Commercial Terms of Service and the Internal use only terms. A procurement team will meet this combination of cost and contract when it evaluates Enterprise Frontier Safeguards (EFS), a Claude Platform feature that is still in beta.